**Customer side here. The key guide wants "your Anthropic organization ID", so I put in ours. And for problems I email Anthropic, correct?**

Both need correcting. If a company that serves you through Claude Platform with Enterprise Frontier Safeguards (EFS) sent you `customer-key-setup.md`, the instructions for creating your own encryption key, use the organization ID printed in that file. It is that company's ID, and it goes wherever the customer-managed encryption key (CMEK) guide for AWS KMS, Google Cloud KMS or Azure Key Vault asks for an Anthropic organization ID. That holds even when your company has an Anthropic organization of its own.

For help, wherever the guide says to contact Anthropic, contact the company that sent you the instructions instead.